Every session that a cron schedule starts can carry its own cost cap, copied from the deployment at the moment it fires. After that copy, nothing distinguishes it from any other budgeted session. In Claude Managed Agents (beta header `managed-agents-2026-04-01`), the setting is the scheduled deployment's `budget`, identical in shape to a session's. Amounts are strings of cents in `USD` only, so a $20 cap is written `"2000"` (and $5 is `"500"`). As a Python argument:

```python
budget={
    "type": "limit",
    "max_list_cost": {"amount": "2000", "currency": "USD"},
},
```